**Building the Create Session address on Google Cloud**

Starting a Claude Managed Agents session through Google Cloud (Anthropic managed) takes two values in the URL: a project, from `$ANTHROPIC_GOOGLE_CLOUD_PROJECT`, and a workspace ID, from `$ANTHROPIC_GOOGLE_CLOUD_WORKSPACE_ID`. They sit on either side of `locations/global`. After the workspace comes the segment `/invoke`, and the beta endpoint's own path, `/v1/sessions`, is appended to that. The finished target for the POST is:

```bash
curl https://claude.googleapis.com/v1/projects/$ANTHROPIC_GOOGLE_CLOUD_PROJECT/locations/global/workspaces/$ANTHROPIC_GOOGLE_CLOUD_WORKSPACE_ID/invoke/v1/sessions
```